**Q: How can I stop Claude Code from using grep and tell it to use rg instead, so it knows what to do next?**

Write a `PreToolUse` hook, which runs before a tool call executes. When your script detects the unwanted call, have it print this JSON to stdout and exit 0:

```json
{
  "hookSpecificOutput": {
    "hookEventName": "PreToolUse",
    "permissionDecision": "deny",
    "permissionDecisionReason": "Use rg instead of grep for better performance"
  }
}
```

A `permissionDecision` of `"deny"` makes Claude Code cancel the tool call. The text in `permissionDecisionReason` is fed back to Claude, so Claude learns why the call was refused. Use this JSON approach by itself in the hook instead of also exiting 2.